A developer building a delivery-route planner needs to change a server setting, and he finds two similar config files in play. He recently turned on the browser console for self-hosted Claude Managed Agents by restarting the Docker Compose stack with the release's mock sign-in provider.

In that stack, the file to edit is `compose.config.oidc.yaml`, not `compose.config.yaml`. After saving his change, he restarts the server container:

```bash
docker compose restart cma-server
```

If he does this from a newly opened terminal, he first repeats the export that selects the mock-provider stack, because it holds only in the terminal where it ran:

```bash
export COMPOSE_FILE=docker-compose.yml:docker-compose.oidc.yml
```

He keeps these commands in a terminal for `docker compose`, separate from the one where his `ant` CLI variables point at the local server.